Before writing evals for a shopping or merchant agent, Claude needs the role, the flow set and real ids, which a fixture-backed backend can supply because it counts as a catalog. The commerce-builder command `/author-commerce-evals` looks under `## Commerce agent decision record` in `CLAUDE.md`, and gathers those three items first if no record exists. What it finds shapes the suite. Two roles get a dataset each. Only flows in the v1 index get cases, apart from one refusing an unindexed write flow. Cases for stubs carry a skip reason, and absent systems get replacement rows. Component assertions hold across renderer modes, since every surface has `ui` events.